**Project tags in reports: expect a lag**

Project tag changes, including those made with the Claude Admin API's beta endpoints, can need some hours to reach reports. During that window, usage that happened after the change may be shown under the previous value, or under no value at all. The correction usually arrives within 1 or 2 days.